Estimating input size from visible text alone undercounts a Claude API conversation that includes thinking. In one Claude Opus 5.5 exchange, 64 tokens went in and 505 came out, with 163 of the output being reasoning that was not shown. The next request measured 583 input tokens. The rule behind such totals is that a kept thinking block is counted at the full length of the thinking, and an empty `thinking` text does not reduce that count.